**`claude doctor` and `/doctor`: mistyped host check**

`claude doctor` lists mistyped hosts, and `/doctor` offers to fix them. The check looks at sandbox site lists and at `domain:` rules. Claude Code 2.1.361 added it on January 6, 2027. The two commands have different roles, one reporting and the other proposing corrections:

```
claude doctor
/doctor
```